After a routine deploy, the bill for a car dealership's sales chatbot climbs. The developer suspects that the long, repeated opening of each prompt is no longer being reused, and spends an afternoon comparing logged requests line by line without finding what changed.

Cache diagnostics pinpoints this. It launched in beta on May 13, 2026, and required the `cache-diagnosis-2026-04-07` beta header. Passing `diagnostics.previous_message_id` on a Messages request made the API report a `cache_miss_reason`, explaining where the prompt cache prefix (the cached opening part of the prompt) diverged from the previous turn. The added request field looks like this, with a placeholder for the ID:

```json
{
  "diagnostics": {
    "previous_message_id": "<ID of the previous message>"
  }
}
```

The developer sends the next chat turn with the header and this field, then reads `cache_miss_reason` to locate the divergence.